A slide-deck generator for sales teams relies on a packaged set of house-style instructions that one engineer registered on Claude Platform months ago. A second team, working in its own project area with its own key, tries to reuse the package and cannot reach it.

This is workspace scoping. A workspace separates projects, environments or teams within an organization, and each request runs in exactly one of them and can access only that workspace's resources. Organization-level requests, such as Admin API requests, are the exception. Skills created through the Skills API are scoped this way, as are files from the Files API and Message Batches from the Batch API. The second team can create the Skill in its own workspace, or send requests that run in the first one. On the Claude API, a key's type and scope decide which workspace its requests run in.